One molecule may appear under several code names and sponsors when it is licensed or partnered across regions. Recording those names as `aliases` keeps it from being counted more than once, and Anthropic's asset-comps skill (anthropics/life-sciences repository) does this while enumerating a drug's competitors. The same phase searches recent review articles, conference abstracts and sponsor pipeline pages for programs from academic sponsors and private companies, which often file nothing publicly. Standard-of-care generics and biosimilars are sought too, where they could reach the market ahead of the studied drug's likely launch.